# How to start a new TypeScript project with the Claude Agent SDK

These steps take an empty folder to a TypeScript project that is ready for an agent script.

**Step 1: choose the folder.** Any folder works. The Claude Agent SDK has access by default to files in the directory it runs from and in that directory's subdirectories, so pick the location with those files in mind.

**Step 2: initialize and install.**

```bash
npm init -y
npm pkg set type=module
npm install @anthropic-ai/claude-agent-sdk
npm install --save-dev tsx
```

The second command writes `"type": "module"` into `package.json`, which lets the agent script use top-level `await`. The last command adds tsx, a tool that runs TypeScript files directly. When an install succeeds, npm prints `added N packages`.

**Step 3: set the API key.** Get a key from the Claude Console and set it as an environment variable in the same shell where the agent will run. On macOS or Linux:

```bash
export ANTHROPIC_API_KEY=your-api-key
```

In Windows PowerShell:

```powershell
$env:ANTHROPIC_API_KEY = "your-api-key"
```

**Step 4: handle `.env` files yourself.** The SDK takes the key from the environment of the process that runs the agent. Placing `ANTHROPIC_API_KEY` in a `.env` file is not enough, because the SDK does not load `.env` files automatically. If you prefer to keep the key there, load the file in your own code before calling the SDK, for example with the `dotenv` package.